Searching for cat pictures on a desktop might take three steps: click at `[640, 60]`, type `pictures of cats`, then capture the screen. Through the computer use toolset (`computer_toolset_20260801`), a model such as `claude-opus-5-6` can plan those steps and deliver `left_click`, `type` and `screenshot` as three `tool_use` blocks in a single response. Although this looks the same as parallel tool use, concurrent execution is wrong here, and the application has to keep the order. Such a planned sequence is called a batch action.